Giving every student the value of a personal, 1-on-1 tutor is what Section COO Taylor Malmsheimer said the company had been able to recreate with AI. The means is a coach that runs on Claude and provides learning that is personalized, contextual and delivered at scale, according to Anthropic's customer case study. Section calls this AI-powered coach ProfAI.